Within the enterprise-search plugin (GitHub repository anthropics/knowledge-work-plugins), the `search-strategy` skill covers rate limiting as its fourth fallback case. When a search is rate limited, Claude is instructed to do three things: note the limitation, return the results from the other connected sources, and suggest retrying later. The skill phrases this as "Note the limitation, return results from other sources, suggest retrying later".